**Q: Can I declare an MCP server with no toolset, or point two toolsets at the same server to split up my config?**

Neither passes validation. The MCP connector (beta, Messages API) pairs each remote Model Context Protocol server in `mcp_servers` with an MCP toolset, the `tools` entry that configures that server's tools. The API checks the pairing in both directions. Each toolset's `mcp_server_name` must match a defined server, and each defined server must be referenced by exactly one toolset. These request fields form a valid pair:

```json
{
  "mcp_servers": [
    {
      "type": "url",
      "url": "https://example-server.modelcontextprotocol.io/sse",
      "name": "example-mcp"
    }
  ],
  "tools": [
    { "type": "mcp_toolset", "mcp_server_name": "example-mcp" }
  ]
}
```

For different settings on different tools, use the per-tool `configs` object inside the single toolset.